**Telling whether a Managed Agents session is working, waiting, recovering or finished**

To follow the state of a session in the Claude API's Managed Agents beta, read its event history. An agent at work shows up as `session.status_running`, and an agent paused for user input as `session.status_idle`. Recovery from an error state, with execution rescheduled, appears as `session.status_rescheduled`. The end of the session is `session.status_terminated`, which covers both completion and error, so it does not by itself mean failure. All four carry `id` and `processed_at`, and List Events returns them:

```
GET /v1/sessions/{session_id}/events
```